Low power is the reason a threshold of P < 0.10, rather than 0.05, can be used to flag a possible difference in treatment effect between subgroups. A result under that level counts only as suggestive and is described with a note that it is exploratory. The p-value comes from the Treatment×Subgroup term in this regression model:

```
Outcome = Treatment + Subgroup + Treatment×Subgroup + [Covariates]
```

This interaction test is the subgroup method specified by the clinical-trial-protocol skill in Anthropic's anthropics/healthcare repository.